**Adding a new kind of search to the pipeline**

A developer who wants graph-based search, a keyword-based index or a specialized domain index alongside vector and BM25 search writes a class with `add_document()` and `search()` methods. Once the coordinating `Retriever` class wraps it, its results join the reciprocal rank fusion merge automatically. This extensibility in the Python multi-index pipeline of Building with the Claude API, a Claude Academy course, comes from all indexes following one shared interface, the `SearchIndex` protocol.